**My Compliance API Activity Feed poller uses `created_at` windows with a small overlap for the 1-minute indexing lag. Fine for Access Transparency events too?**

That overlap is too short and can lose events. The feed's usual 1-minute indexing lag doesn't apply to Access Transparency's two types, `anthropic_access` (human views by Anthropic personnel) and `cmek_preserve` (content preservation). Either can show up as late as 2 business days after its `created_at`, the time Anthropic recorded it. By then your poller has moved past the matching window.

For these types, make consecutive windows overlap by 2 business days or more. In practice, set each request's `created_at.gte` at least that far before the previous request's `created_at.lt`.